Helm commands for checking a Claude Enterprise MCP tunnel assume `values.yaml` and the name `mcp-tunnel`, unless a step says otherwise. An install with another install name uses that name in place of `mcp-tunnel` in each step and command. Docker Compose commands run in the install's deployment directory. Argo CD and `kubectl apply` installs, Kustomize included, follow the Helm instructions wherever their tool has no instructions of its own.